A release coordinator has a script that reads a Linear issue by the short code everyone uses, `ENG-123`, and it works. When he passes the same code while attaching a pull request link, Linear won't take it. The explanation is in the `linear-api` skill reference of Anthropic's claude-tag-plugins repository: Linear GraphQL mutations always want UUIDs. The lookups `issue(id:)` and `team(id:)` accept human-readable identifiers as a convenience, but `issueId` and `teamId` inputs do not. The fix is to fetch the UUID first:

```graphql
{ issue(id: "ENG-123") { id } }
```

He then passes the returned UUID as `issueId` in the mutation. Teams work the same way: `team(id: "ENG")` is accepted for the lookup, and the UUID it yields goes into `teamId`.